**My storage ignores range requests. Can my Claude connector still hand files back to users?**

Yes, with a ceiling on size. For downloads through the experimental MCP files extension (`io.modelcontextprotocol/files`), storage that can't serve parts should answer a `GET` that has a `Range` header with status `200` and the whole file. The cost is that a file too large for one request can't be fetched at all.

Storage that does serve parts answers two kinds of request. A `GET` for the whole file gets status `200` and the whole file. A `GET` with a `Range` header gets status `206`, the bytes that the header asks for, and a `Content-Range` header.